Leaving `strict: true` off a Claude API tool definition means that the tool's inputs are not held to its schema. Claude might send a value of an incompatible type or omit a required field, and either mistake can break the function and cause a runtime error. For an integer parameter named `passengers`, a non-strict call might contain `"two"` or `"2"`. Strict tool use produces `passengers: 2` instead, and the guarantee holds when the stop reason is `tool_use`.